A valid `anthropic-version` header is mandatory on any plugin management request that omits `ce-plugins-2026-09-01`. Omitting that beta header became allowed on December 14, 2026, when the API came out of beta. Claude Enterprise organizations rely on it to control who can use each plugin, take inventory of their plugins, and publish versions from their own pipelines. Its name is the Plugins API.